**How many API calls does it take in Go to get a Claude Managed Agents session with my agent, my environment, async tools and a mounted file? I've sketched four.**

One, provided that the agent, the environment and the uploaded file already exist. `client.Beta.Sessions.New` in the Anthropic Go SDK accepts all four settings together:

```go
session, err := client.Beta.Sessions.New(ctx, anthropic.BetaSessionNewParams{
    Agent:         anthropic.BetaSessionNewParamsAgentUnion{OfString: anthropic.String(agent.ID)},
    EnvironmentID: environment.ID,
    AsyncTools: anthropic.BetaManagedAgentsSessionAsyncToolsParamsUnion{
        OfEnabled: &anthropic.BetaManagedAgentsSessionAsyncToolsEnabledParams{},
    },
    Resources: []anthropic.BetaSessionNewParamsResourceUnion{{
        OfFile: &anthropic.BetaManagedAgentsFileResourceParams{
            FileID:    file.ID,
            MountPath: anthropic.String("/data.csv"),
        },
    }},
})
```

`Agent` references the stored agent ID through `OfString`, and `EnvironmentID` takes the environment's ID. Async tools are switched on by selecting the `OfEnabled` variant of the `AsyncTools` union with an empty params struct. Agents are persistent, so create yours once during setup and reuse its ID here instead of creating one in the request path.